Marcus builds a literature-search tool for a university library. The search has several stages, and he wants students to read a short line of text, in plain words, saying which stage has begun before the final answer comes back.

A log message in the Model Context Protocol (MCP) does this job. In the Python MCP SDK, a tool function receives a context object, typed `Context`, and its `info()` method sends a log message to the client during execution. The method is awaited:

```python
await context.info("About to do research...")
```

Marcus places one such call before each stage, for instance `await context.info("Writing report...")` ahead of the report step. The server only emits the message. Students see it once the client application has a logging callback that displays it.